To learn how many searches Claude ran during a streamed Messages API request with the web search tool, read the `usage` object on the `message_delta` event. It holds four token counts (`input_tokens`, `cache_creation_input_tokens`, `cache_read_input_tokens`, `output_tokens`) and a nested `server_tool_use` object. The search total is inside that nested object as `web_search_requests`, so a single search shows up like this:

```json
"server_tool_use":{"web_search_requests":1}
```